Ten tools for tables are split across views, rows, columns and the tables themselves. Views have `table_view_manage` and `table_view_delete`. Rows have `table_rows_read`, `table_rows_manage` and `table_rows_delete`, and columns have the matching `table_columns_read`, `table_columns_manage` and `table_columns_delete`. Creating and deleting a table are covered by `table_create` and `table_delete`. The Claude marketplace lists all ten under the Superhuman Docs plugin for Claude.